**Ruby and the Claude API: an annotated script**

The script below asks Claude for a haiku through the Anthropic Ruby SDK. It lives in a Bundler project, prepared once from the shell:

```bash
mkdir claude-quickstart && cd claude-quickstart
bundle init
bundle add anthropic
```

Save the program as `quickstart.rb`:

```ruby
require "anthropic"                                   # (1)

client = Anthropic::Client.new                        # (2)

message = client.messages.create(                     # (3)
  model: Anthropic::Model::CLAUDE_OPUS_5_6,           # (4)
  max_tokens: 1000,
  messages: [
    {role: "user", content: "Write a haiku about a lighthouse."}  # (5)
  ]
)

message.content.each do |block|
  puts block.text if block.is_a?(Anthropic::Models::TextBlock)    # (6)
end
```

1. The opening line loads the `anthropic` library that `bundle add` brought into the project.
2. No key appears in the code. The SDK uses the credentials from `ant auth login` automatically, unless `ANTHROPIC_API_KEY` is set, and it reads that variable without further setup.
3. One call to `client.messages.create` carries the whole single-turn request as keyword arguments: `model:`, `max_tokens:` and `messages:`.
4. The constant for Claude Opus 5.6 belongs to `Anthropic::Model`, with no trailing s.
5. A message is a plain hash whose keys are the symbols `role:` and `content:`.
6. The reply arrives as a list of content blocks, and only text blocks get printed. Their class belongs to `Anthropic::Models`, with a trailing s.

Notes 4 and 6 deserve a second look, because the two namespaces differ by a single letter: singular when naming the model, plural when testing a block with `is_a?`.

Launch the script through Bundler:

```bash
bundle exec ruby quickstart.rb
```